**`--format jsonl` for list output in the `ant` CLI**

`--format jsonl` makes `ant`, the Claude API's command-line tool, print each item of a list as one line of JSON. It is the format to use for parsing list output in a script. Since an item never spans lines, `head` and `grep` return whole items. List endpoints auto-paginate, so the script doesn't request pages itself.

```bash
ant models list --format jsonl | head
```